# Decision guide: which Task tool output has the data you need?

An application on the TypeScript Agent SDK sees different information depending on which of Claude Code's Task tools Claude called. Use the question you are trying to answer to pick the output.

**First, check that the Task tools are in play.** On Claude Code v2.1.268 and later (SDK v0.3.268 onward), task-tracking tools are available by default only on Claude Opus 4.7, Claude Sonnet 4.6, Claude Haiku 4.5 and earlier models; other models, unrecognized model IDs included, need an opt-in. Where they are available, you get `TaskCreate`, `TaskGet`, `TaskUpdate` and `TaskList`, unless `CLAUDE_CODE_ENABLE_TASKS=0` is set, in which case `TodoWrite` replaces all four.

**"What is on the list right now?"** Use `TaskList`. Its `tasks` array is a snapshot of every task in the current list.

**"What are the full details of one task?"** Use `TaskGet`. Its `task` field holds the complete record, or `null` if the ID is not found, so guard against `null` before reading properties.

**"What did that call change?"** Use `TaskUpdate`. The output has `success`, `taskId` and `updatedFields`, which names the fields that changed. It can also include `error` and `statusChange`, an object with `from` and `to`.

The two read tools overlap without being identical:

| Field | `TaskList` item | `TaskGet` record |
| - | - | - |
| `id`, `subject`, `status` | Yes | Yes |
| `blockedBy` | Yes | Yes |
| `description` | No | Yes |
| `blocks` | No | Yes |
| `owner` | Optional | No |

A board that shows subjects, statuses and owners can be drawn from `TaskList` output alone. A detail pane that shows the description or `blocks` needs `TaskGet` output. An activity feed that reports a move from one status to another fits `statusChange` in `TaskUpdateOutput`, provided the code allows for that field being absent.